An operations engineer inherits a Claude Code plugin that talks to an internal service. The credential has not changed since the plugin was written, and nobody can tell her which permissions it needs. She wants to know what proper upkeep looks like.

Three pieces of advice from the plugin-dev toolkit apply. In its mcp-integration skill, the server types reference for MCP (Model Context Protocol) servers tells plugin developers to rotate tokens regularly, to implement token refresh, and to document the scopes required. It says "regularly" without naming a fixed interval.

These items belong to the reference's token management list, alongside never hardcoding tokens and supplying them through environment variables. She sets a recurring date to replace the token, adds refresh handling, and writes down the scopes the token must have.